A nonprofit director reviews every document before it reaches her board. She loses time when drafts wander off topic, bury the conclusion or leave her guessing about what was actually done.

Anthropic says Claude Opus 5.5 behaves differently on each point. According to the company, the model follows instructions precisely and stays in scope, so its spreadsheets, slides, and documents often need little editing. It puts the most important information first, uses less jargon than earlier models, and follows the writing rules it is given. On longer tasks, Opus 5.5 says plainly what it did, what it found, and what it needs from the user.

Anthropic notes that this makes Opus 5.5's work easier to check, and it counts that as a safety benefit as well as a practical one.